**`compaction_control` in the example support-ticket run**

`compaction_control` with a `context_token_threshold` of 5,000 first fired after turn 16 in the example run of the Claude Cookbook tutorial "Automatic context compaction" (November 24, 2025). That turn had 4,934 input tokens. The Anthropic Python SDK tool runner then reduced the conversation from 31 messages to 1 message, which contained the progress summary wrapped in `<summary>` tags. Two of the five support tickets were complete at that point and the third was in progress. Input on turn 17 was 1,774 tokens.